About ten lines of code and a couple of days were what one AI presentation company needed to get Claude working in its product. The figures come from the company's co-founder, Jon Noronha, and describe his own team's experience as reported in an Anthropic customer story. The company is Gamma, which had decided to A/B test Claude 3 Haiku against the language model solution it was already running.